`ClaudeCodeUserMemoryUpdated`, with `type` set to `claude_code_user_memory_updated`, is one of the activity objects returned by Anthropic's Compliance API at `GET /v1/compliance/activities`. It reports that a user's synced private Claude Code memory was updated or deleted on Anthropic servers. The unit of its counts is the memory file path: `keys_written_count` is the number of paths created or updated, and `keys_deleted_count` is the number of paths removed. Its `deleted_all` flag is true when one request deleted the user's entire synced memory for that scope.